**Thinking modes and effort defaults: Claude Opus 4.6 beside the current models**

Claude models have offered two ways of controlling thinking. In extended thinking, the manual mode of earlier models, the developer sets `budget_tokens`. In adaptive thinking the model itself decides how much to think, and the developer steers that decision through the effort parameter.

Claude Opus 4.6 sits at the transition between the two. It supports adaptive thinking, and extended thinking is deprecated on it, so new work on this model should rely on adaptive thinking and effort instead of `budget_tokens`.

The current lineup has gone further. Adaptive thinking is always on for Claude Opus 5.6, Claude Fable 5.2, and Claude Sonnet 5.6. Claude Haiku 5.5 supports adaptive thinking without the always-on designation.

Because effort steers thinking, the value that applies when a request omits the parameter matters. On the Claude API the defaults fall into two groups:

| Default effort | Models |
| :--- | :--- |
| `high` | Claude Opus 4.6, Claude Fable 5.2 |
| `medium` | Claude Opus 5.6, Claude Sonnet 5.6, Claude Haiku 5.5 |

Consider an application that never sets effort and moves from Claude Opus 4.6 to Claude Opus 5.6. Its context window remains 1M tokens and its maximum output remains 128K. Its price per million input and output tokens falls from $5 / $25 to $4 / $20, and the knowledge cutoff advances from May 2025 to October 2026. Two thinking-related things change as well, though nobody edited a setting: effort goes from `high` to `medium`, and adaptive thinking becomes always on.